Leftover tool calls are possible after a refusal and a fallback: the refused model's call may remain in the content of the turn's message. That call should not be run. When streaming with the Claude TypeScript SDK's beta tool runner, exit the outer loop without executing tools whenever the finished message contains a `tool_use` block and reports the stop reason `end_turn`.

```typescript
for await (const messageStream of runner) {
  const message = await messageStream.finalMessage();
  if (message.stop_reason === "end_turn" && message.content.some((b) => b.type === "tool_use")) {
    break;
  }
}
```